A machine learning engineer maintains a search assistant over vendor contracts. It spends a lot of context on retrieved text, and the right contract often lands second or third in the results. She can try Summary Indexed Documents, an approach to Retrieval-Augmented Generation (RAG) described in the Claude Cookbook guide "Summarization with Claude" (August 7, 2024). The method summarizes each document concisely and asks a model to rank the summaries by relevance to the query. According to the guide, this is a more efficient way of ranking documents for retrieval and uses less context than traditional RAG methods. The guide also reported that it outperformed other RAG methods by consistently ranking the correct document first, a claim limited to specific tasks. In the Python example, `claude-sonnet-5-5` writes the summaries and a `rank_documents` method uses Haiku to rate them.